**What ID do I pass to read or update my organization's compliance settings in the Anthropic TypeScript SDK?**

You don't pass one as an argument. The beta resource `client.beta.organization.complianceSettings` has two methods, `retrieve` and `update`, and each takes only a params object. The endpoint path has no ID placeholder either.

```ts
// GET /v1/organizations/compliance_settings
client.beta.organization.complianceSettings.retrieve({ ...params });

// POST /v1/organizations/compliance_settings
client.beta.organization.complianceSettings.update({ ...params });
```

On your Anthropic SDK `client`, call `retrieve` to read the organization's compliance settings with a GET, and call `update` to change them with a POST to the same path. Both calls return `BetaComplianceSettings`.